**Saw `BetaAsyncAbstractComputerToolset20260801` in a colleague's Python branch. What is it, and does the browser side have a counterpart?**

That's the async version of the computer toolset class in Anthropic's Python SDK, the beta class that connects Claude's computer use tool to a desktop you supply. The browser side does have one: `BetaAsyncAbstractBrowserToolset20260801`, the async class for the browser use tool. The two names differ only in `Computer` versus `Browser`, and both end in `20260801`. For details on using them, read the Python SDK's browser toolset guide and computer toolset guide in the `anthropics/anthropic-sdk-python` GitHub repository, which also describe each constructor option.